**Troubleshooting guide: surprising `denyRead` results on Linux in Anthropic Sandbox Runtime**

In Anthropic Sandbox Runtime (srt), `denyRead` lists paths a sandboxed process may not read. On Linux, globs in it are expanded and enforced with mounts. Match the symptom to its cause.

**Output vanished after the command finished.** Check whether the output directory is read-denied. One listed literally in `denyRead`, or a non-empty one matched by a pattern ending in `/**`, is replaced by a tmpfs mount that looks empty and accepts writes. Whatever is written there is lost on exit, and files the host adds afterwards are hidden too.

**A matched directory has no mount.** It was probably empty when the command was wrapped. Only a matched symlink to a directory is always mounted, on the directory it leads to.

**Files meant to be denied are readable.** Look for a wildcard in the first path component, such as `/**/*.pem` or `/opt*/keys/**`. The pattern lacks a literal starting directory, is skipped, and hides nothing, also when it is the path of a `mode: "deny"` credential file. `SandboxManager.getLinuxGlobPatternWarnings()` returns such entries after the skipped write patterns; otherwise only a line under `SRT_DEBUG` shows it.

**An allowed path is unreachable.** It may lie beneath a directory the expansion could not list. That directory is denied whole, and neither `allowRead` nor `allowWrite` paths under it are bound back. An untyped entry that cannot be looked at is handled alike. A `denyRead` entry that cannot be inspected, or that leads to `/`, hides the nearest directory above it.

**A file is denied under a name never configured.** The expansion descends symlinked directories and mounts at the real path, so the denial applies to every name leading there. Links back up the tree are not descended and deny their target only when matched themselves, and links resolving to nothing are skipped.